Thousands of routine questions reach a credit union's support desk, and its manager needs quick replies on a tight budget. Which part of the Claude family fits that kind of work? Anthropic's financial services guide to building autonomous AI agents points to Claude Haiku models. It says they provide "lightning-fast responses for high-volume, cost-sensitive applications," and gives customer support and document processing as its two examples. The manager's desk matches the first example directly, and a back-office team handling large numbers of documents would match the second. This positioning covers Haiku models as a group, with no particular version named. The guide offers it as part of choosing a Claude model to match a financial services use case and its performance requirements, with Sonnet and Opus models positioned for other needs.